**Q: I'm new to this. I installed claude-for-msft-365-install and was told to "run setup". What will that actually do?**

The command is `/claude-for-msft-365-install:setup`, and you type it inside the session after installing the plugin. It is an interactive wizard with three jobs: it provisions cloud resources, it handles admin consent, and it writes the manifest, the XML file customized for the Claude Office add-in. All of this serves the plugin's purpose, which is to configure the add-in to call your own cloud (Vertex AI, Bedrock, or an LLM gateway) instead of Anthropic's API. After a later plugin update, you re-run the wizard only if you need to regenerate the manifest with new options.